**My dashboard reads token counts off the compaction span for our Claude Managed Agents sessions. That's the right place for them, isn't it?**

Not anymore. With the December 16, 2026 update to Claude API tracing (the OpenTelemetry spans that the API exports for you), compactions in Managed Agents sessions are covered by tracing, and a compaction's model and token usage sit on the spans for its model requests. Any query that pulls the model or token usage from the compaction span, `anthropic.compaction`, needs updating. Point your dashboard at the spans for the compaction's model requests and read both values there.